**Ruby SDK: where did `methods` go on a Claude Tag domain entry?**

*I copied field names from a JSON sample. Since I'm also porting to other languages, what else is renamed?*

In Ruby, the `methods` match field is called `http_methods`. The JSON names don't carry over unchanged to every SDK for the Claude Tag API (beta, Claude Enterprise only). Rust exposes `match` as `request_match`, while C# and Go use `Match`. For `read_only`, Java and PHP use `readOnly`. Watch capitalization on `bundle_id`, which has three variants:

| SDK | Name for `bundle_id` |
| --- | --- |
| Java | `bundleId` |
| PHP | `bundleID` |
| C#, Go | `BundleID` |